Shadow AI discovery is a step in the ai-governance-legal cold-start interview that asks what AI is actually in use beyond the approved tools. It covers three categories. The first is AI embedded in already-approved tools, such as Slack AI summaries, Microsoft Copilot, Salesforce Einstein, Gmail smart compose and Zoom AI Companion, which the skill says many organizations never triaged as AI. The second is consumer AI that employees adopted informally: ChatGPT, Gemini, Claude, Perplexity. The third is vendor AI the company may not know about, like CRM scoring, document classification or HR screening features.